**Picking a lockfile when you publish a Claude Code plugin**

There is no fallback between package managers when Claude Code installs a plugin's dependencies. It matches one lockfile, takes that file's package manager from the user's PATH, and leaves any other lockfile unused if the tool is absent. Authors seeking the widest reach should therefore ship an npm lockfile. Publishing adds a wrinkle: npm drops `package-lock.json` from published packages, so a plugin delivered through an npm source should carry `npm-shrinkwrap.json`.